`apiSource` is a field in TRES Finance pricing requests that selects a price source. The tres-cost-basis skill in the TRES Finance plugin for Claude Code tells Claude to use it when the default source comes back empty, trying `COINMARKETCAP`, `CRYPTO_COMPARE`, `REGULAR_FLOW`, `COINBASE`, `BINANCE`, `KRAKEN` in that order. An empty result is `prices: {}`, common for obscure, delisted or DeFi-wrapped tokens. If all sources are empty, Claude should inform the user, ask for a manual price, and suggest an approximate value for a known token (e.g. BUSD-pegged tokens ≈ $1.00).

```json
{
  "requests": [
    { "assetClass": "4272", "currencies": ["USD"], "timestamp": "2020-11-24T09:01:26Z", "apiSource": "COINMARKETCAP" }
  ]
}
```